`xhigh` and `max`, the two highest effort levels on Claude Haiku 5.5, are for cases where your evals show a gain in quality. Anyone using them should also compare performance, cost and speed with Claude Sonnet 5.6. Both levels require adaptive thinking on Claude Haiku 5.5, which a request gets by omitting the `thinking` field or by stating it:

```json
{
  "model": "claude-haiku-5-5",
  "thinking": {"type": "adaptive"},
  "output_config": {"effort": "xhigh"}
}
```